# Comparing three Anthropic announcements for public sector users of Claude

Three Anthropic articles described government access to Claude, and each announced a different kind of status. The table sets them side by side as they stood on their publication dates.

| Article date | What it covered | Status announced |
|---|---|---|
| November 30, 2026 | Claude Mythos 5.2, Opus 5.5 and Sonnet 5.5 in AWS GovCloud (US) | Usable for cyber defense by verified U.S. public sector security teams |
| September 30, 2026 | Claude for Government | Generally available |
| September 30, 2026 | Claude Code CLI and Claude for Microsoft 365 | Early access |
| April 2, 2025 | Claude on Google Cloud's Vertex AI | Authorized for FedRAMP High and IL2 workloads |

**Access tied to audience and purpose.** The November 2026 article addressed cyber defenders. It said that security teams in the U.S. public sector, once verified, could use the three named models in AWS GovCloud (US) for defensive work, which included finding hidden vulnerabilities and fixing them.

**Release stage.** The September 2026 article reported two stages at once. Claude for Government had reached general availability, while Claude Code CLI (the command-line interface) and Claude for Microsoft 365 were offered in early access. A reader should keep those labels apart, because the general availability claim was made for Claude for Government.

**Compliance authorization.** The April 2025 article, the oldest of the three, concerned two workload designations, FedRAMP High and IL2, and it tied the authorization to Google Cloud's Vertex AI. According to Anthropic, this let federal agencies and defense organizations use Anthropic's models while satisfying strict compliance requirements.